A developer preparing a forecast for a document-translation service remembers a savings percentage from an Anthropic write-up and pastes it into the finance slide as a commitment.

That number cannot carry a promise. Anthropic's published cost-saving measurements for the Claude API give the direction and rough size of an effect; they are directional, not guarantees. Per-model figures also change with each model release, so a remembered value may be out of date.

Two steps produce a usable forecast. First, fetch the current Pricing and Cost Optimization pages; where they differ from a measured figure quoted earlier, the fetched page wins. Second, validate on the translation service itself by applying a lever, testing it and measuring cost per completed translation. Only that validation makes a number true for this project, so the slide should show the measured result.